Whether a paper's visuals reflect its underlying data is a separate question from whether its reported statistics reproduce. A bar height, an error bar or a plotted data point may not match the raw values. Once the statistical verification is done in Claude.ai, the user can continue the conversation and have Claude compare a figure, chart or table against the uploaded data and report any discrepancies.